**Decision Guide: Does Ad Library by Markifact Fit a Research Task?**

Ad Library by Markifact is Markifact's plugin for searching ad libraries from inside Claude, including the Meta Ad Library. Four questions help to match a task against what Markifact says the plugin does.

**Is the task about competitors' ads?** The plugin's `ad-library` skill is intended for competitor ad research, and it works by searching public ad libraries through Markifact.

**Is the platform covered?** Markifact names five platforms, and the skill names four libraries that correspond to them:

- Facebook and Instagram ads are researched in the Meta Ad Library.
- Google ads are researched in the Google Ads Transparency Center.
- TikTok ads are researched in the TikTok Ad Library.
- LinkedIn ads are researched in the LinkedIn Ad Library.

**Is the wanted information of the kind the plugin retrieves?** Markifact states that its Ad Library MCP, the part credited with finding the ads, pulls three things from them: copy, creatives and dates. It also says the MCP compares the messaging and offers in competitors' ads. A request to compare the offers that two rival brands advertise on TikTok and Instagram falls within that description.

**Does an ad account have to be connected first?** Markifact's listing says that no ad account connection is needed, so by that statement a team can use the plugin without linking one.